A client that drops a run from its bookkeeping at the first failure report stops listening one event too early. In Claude Managed Agents (beta), a failed dynamic workflow run (a run the agent started within a multiagent session) reports its failure in two steps. The earlier step carries the error and leaves the run unfinished. The later step closes the run with `result.type: "error"` and an identical error attached. The earlier event is named `workflow_run.error`, and the closing one, which is the signal to stop tracking, is `workflow_run.status_ended`.